**My workflow starts on a website but then moves into desktop applications outside the browser. Will Claude's browser use tool cover all of that?**

It isn't the right fit for that job. The browser use tool (`browser_toolset_20260801`) in the Claude API is meant for tasks that stay inside webpages. Once a task needs a whole desktop, choose the computer use tool instead. The two differ in how Claude perceives what it is operating. The computer use tool works through screenshots and coordinates alone. The browser use tool offers screenshots and viewport coordinates too, and it additionally exposes page structure such as the accessibility tree, elements, forms, and tabs. For a workflow spanning several desktop applications, that means computer use.